The Enterprise Admin API key used to manage a Claude Tag Bundle's plugins carries a separate scope for each task. A Bundle loads plugins into Claude's sessions in Slack, and the Claude Tag API behind it is in beta for Claude Enterprise organizations only.

- `read:claude_tag` allows reading the plugins on a Bundle.
- `write:claude_tag` allows changing them.
- `read:plugins` allows finding the IDs of your organization's plugins.